`type`-style fields that are required and allow exactly one value become constants when a Claude API integration migrates to API version `2026-10-21`. Earlier SDK versions gave each of these fields a dedicated enum type containing one member, and those enum types have been deleted. Five SDKs are affected: C#, Go, Java, PHP, and Ruby. The change is limited to how code names the value, because the JSON that the SDK sends and the JSON that it reads are identical to what they were before.